Long tool output that stops at 10,000 bytes in a session transcript from Anthropic's Compliance API has hit the default truncation. A caller who needs more can request a larger size, up to about 1 MiB per item. Two kinds of item are cut this way, in local and remote transcripts alike: the input of each `tool_use` block (the tool call) and each `text` entry of a `tool_result` (what the tool returned).